An infrastructure contractor is setting up a monitoring tool that asks for a key telling PagerDuty where to send its events. He also wants to see which connections the service already has, and cannot find a call that lists them.

What he needs is an integration, a routing key for monitoring systems. The `pagerduty-api` skill in Anthropic's `claude-tag-plugins` repository says `POST /services/{id}/integrations` creates one with this body shape:

```
{"integration":{"type":"events_api_v2_inbound_integration","name"}}
```

The integration's `integration_key` is the routing key for the Events API, so that is the value for his tool. `/services/{id}/integrations/{iid}` supports GET and PUT for one integration.

There is no list GET for integrations. He reads the existing ones through the service itself:

```
GET /services/{id}?include[]=integrations
```